**What exactly does `OTEL_LOG_TOOL_DETAILS=1` add?**

*I want to know which shell commands my Claude Agent SDK agent ran. A teammate mentioned `OTEL_LOG_TOOL_DETAILS=1`. Does it only add the commands?*

It adds more than commands. Setting `OTEL_LOG_TOOL_DETAILS=1` puts three things into the OpenTelemetry export:

- Tool input arguments, such as file paths, shell commands, and search patterns, on `claude_code.tool_result` events.
- Real agent, skill, plugin, and MCP server names on the cost and token metrics.
- The policy or built-in rule that the auto mode classifier named when it blocked a call, recorded as `classifier_category` on `claude_code.tool_decision` events.

The variable is opt-in, and it should stay unset unless your observability pipeline is approved to store the data your agent handles.